**Claude Agent SDK message types without partial messages**

`StreamEvent` is the only message type missing when partial messages are left off in the Claude Agent SDK; every other type is still yielded. Common ones are:

* `SystemMessage`, for session initialization
* `AssistantMessage`, for complete content blocks
* `ResultMessage`, for the final result
* a compact boundary message, indicating when conversation history was compacted

These are the frequent types, not an exhaustive list.